The `document` content block in the Claude Messages API can point to a Files API upload through `source: { type: "file", file_id }`. Two more fields can accompany that source. `title` gives the document a name, and `citations: { enabled: true }` turns citations on. In this TypeScript example, `uploaded.id` is the ID returned by the upload.

```typescript
{
  type: "document",
  source: { type: "file", file_id: uploaded.id },
  title: "Q4 Report",
  citations: { enabled: true },
}
```